**Q: We run several Claude Managed Agents and I'd love to see which ones use the most tokens. Can the analytics API split that out?**

It can. The Claude API's beta endpoint `GET /v1/organizations/analytics/usage` includes these `group_by[]` dimensions for Claude Managed Agents:

- `agent_id` is the agent whose session incurred the usage.
- `deployment_id` is the deployment that started the session.
- `environment_id` is the environment the session ran in.

```
GET /v1/organizations/analytics/usage?starting_at=2026-03-01T00:00:00Z&group_by[]=agent_id
```

All three fields are null for usage outside a managed session. `deployment_id` has one more null case: sessions that no deployment started. A null `deployment_id` therefore doesn't prove that the usage came from outside Managed Agents. Each field is populated only when you include it in `group_by[]`.